**If I see `action: "paused"`, the Claude Meetings assistant was definitely paused from that moment, right? And why is the actor sometimes the system?**

Not necessarily. On the Compliance API's `meeting_assistant_updated` activity (from GET `/v1/compliance/activities`), the actions `paused` and `resumed` record that a request was made, and that request may not take effect. Treat them as evidence that someone asked, not as confirmation of the assistant's state. As for your second question, the actor of a `paused` record is the system when someone in the meeting asked the Claude Meetings assistant itself to pause. In that case the `actor` field shows the system even though a participant in the call prompted the pause request.